Clearance, freedom-to-operate (FTO) and open source (OSS) findings from Anthropic's ip-legal plugin follow escalation routing that the user sets during onboarding. To build it, Claude is instructed to learn the team's current channel, whether Slack, email, a ticket or a standing meeting, and a realistic turnaround: same day, 24 hours or end of week. The instruction comes from the plugin's cold-start-interview skill in the claude-for-legal repository, which says the routing gets no section of its own and belongs inside the practice profile's `## Enforcement posture`.